**Questions and Answers on a Step 4 Draft from the Clinical Trial Protocol Skill**

*How can I tell that Step 4 has finished?*
The clinical trial protocol skill in Anthropic's life-sciences repository has Claude update `waypoints/02_protocol_metadata.json` once the operations file is written. `step_4_status` becomes "completed", the `sections_completed` array grows, a `waypoint_files` object listing the section files is added, and the notes are refreshed. `protocol_status` reads "sections_complete", with final concatenation still to come.

*Is the protocol final at that point?*
No. The notes in the skill's example metadata describe it as a draft for planning purposes. They state that it still needs biostatistician review, clinical expert review, IRB (Institutional Review Board) approval and FDA feedback.

*What do the statistical and design abbreviations mean?*
In the skill's example abbreviation list, ITT is Intent-to-Treat and PP is Per-Protocol. ANCOVA is Analysis of Covariance, while MMRM is Mixed Model for Repeated Measures. HR, OR and CI stand for Hazard Ratio, Odds Ratio and Confidence Interval. PRO means Patient-Reported Outcome, and SoA means Schedule of Activities.

*Which safety abbreviations are included?*
Three name kinds of event or reaction: Adverse Event (AE), Serious Adverse Event (SAE) and Suspected Unexpected Serious Adverse Reaction (SUSAR). The examples also include Common Terminology Criteria for Adverse Events (CTCAE), Medical Dictionary for Regulatory Activities (MedDRA), System Organ Class (SOC) and Data Safety Monitoring Board (DSMB).